**Can I send a teammate a link that opens Claude Desktop on our build server?**

Yes. Claude Desktop supports SSH links, which open its page for starting a new session on an SSH host. An SSH session is one where Claude Code runs on a remote machine instead of the user's own computer. Write a `claude://code/new` link and set the `ssh_host` parameter to the server:

```text
claude://code/new?ssh_host=build.example.com
```

Your teammate needs Claude Desktop v2.110.0 or later, because SSH links require that version. Opening the link doesn't silently connect them: since anyone can write such a link, Desktop asks the user to confirm before it selects the connection.